**The `sharepoint_*` tools with a personal Microsoft account**

The `sharepoint_*` tools, meaning the tools in Claude's Microsoft 365 connector whose names begin with `sharepoint_`, are available to personal Microsoft accounts. With such an account they work on the person's own OneDrive, including shared items that the person has added to it. They don't use the `Sites.Read.All` permission in this case. Connecting a personal account such as Outlook.com or Hotmail is possible on Free, Pro, Max, and Ultra plans.